**I inherited two secrets, one starting `sk-ant-admin01-` and one starting `sk-ant-api01-`. What are they? I guessed the second is for calling Claude models.**

It isn't; Claude API keys for calling models begin with `sk-ant-api03-`. The prefixes on your two keys identify these types:

- `sk-ant-admin01-` marks a Console Admin API key. Which Compliance API scopes it carries depends on when it was created. For example, it has `read:compliance_activities` if it was made while the Compliance API was on for the organization.
- `sk-ant-api01-` marks an Enterprise Admin API key, which has whatever scopes were selected at creation.

You may also hear the second kind called a Compliance Access Key. That name applies when an Enterprise Admin API key holds only Compliance API scopes.